A research agent on Claude Managed Agents has been working for several turns when its operator wants every further summary kept under 200 words. Rewriting the agent's `system` field is not possible, since that field is locked while the session runs. The operator instead needs an instruction that begins on the current turn and persists through each turn after it. On models that support mid-conversation system messages, sending a `system.message` event does this.